`API provider` and `Anthropic base URL` are two conditional lines on the **Status** tab that Claude Code opens when you enter `/status`. `API provider` appears only when the session uses a cloud provider or a Claude apps gateway. `Anthropic base URL` appears only when the `ANTHROPIC_BASE_URL` environment variable is set. If either line is present, the connection isn't eligible for the HIPAA configuration, the Claude Enterprise setting for organizations that handle protected health information under a Business Associate Agreement with Anthropic. Claude Code still works on such a connection but doesn't apply that configuration.